**A few users have no `user.groups` on their Cowork and Claude Desktop telemetry, though their terminal data has it. I expected long lists to be cut short. What's going on?**

The Claude apps gateway doesn't truncate this attribute; it drops it entirely. `user.groups`, the comma-separated list of a user's identity provider groups, is left off that user's Desktop and Cowork telemetry in two cases: the list runs past 255 characters once percent-encoded, or a group name contains a comma or an equals sign. Terminal Claude Code sessions for the same user keep carrying the full list.

Check versions too: the attribute needs Claude Code v2.1.265 or later on the gateway server and Claude Desktop 1.24012 or later on the developer's machine.